**Briefing: the four key features Bentley lists for the OpenSTAAD MCP Server**

Bentley Systems Inc. presents its OpenSTAAD MCP Server, which links Claude to STAAD.Pro through the OpenSTAAD API, under four feature headings in the Claude marketplace. Each is the developer's own account of the product.

**Fast and flexible.** Two promises sit under this heading. One concerns speed, described as minimal latency. The other concerns reach: users can interact with every STAAD.Pro feature, provided that the feature is covered by the OpenSTAAD API.

**AI-friendly.** This heading is about the AI agent that uses the server. Through dedicated tools, the server supplies documentation, guidance and feedback, with the aim of helping the agent ramp up quickly on the STAAD.Pro API.

**Multi-instance support.** The server is not confined to a single running copy of STAAD.Pro. It connects to several running instances simultaneously, and the stated purpose is to parallelize tasks across models.

**Privacy-first.** Bentley's wording is brief: "All processing happens locally on your machine. No data is sent to the cloud. No telemetry."

The four headings address different things. The first describes speed and coverage, the second describes the help given to the agent, the third describes how many STAAD.Pro instances can be reached at once, and the fourth describes where processing takes place and what is not sent or collected.